A reliability engineer reads a breakdown summary for a compressor and wants to be sure the counts in it match the data rather than someone's recollection. The `breakdown-to-next-report` skill in the Claude for Manufacturing plugin requires what it calls a figures block for this purpose. The block covers how many maintenance records the asset has, how many of them carried usable notes, and how many downtime events and minutes there are. Each number must be printed from a query run in the current session, listed together with that query, and quoted by the prose rather than retyped, per `../../shared/computed-figures.md`. The skill's stated reason is that a chain summary is where a count most often drifts from the step that produced it. To check a figure, the engineer looks at the query listed beside it in the block.